`customID` appears on both sides of a message batch in the Claude PHP SDK. Going in, it is an array key that gives a request its ID, and `custom_id` is an equally valid way to write that key (`customId` is not, since it goes out as written). Coming back, it is a property of each result entry, read as `$entry->customID`.

```php
$batch = $client->messages->batches->create(requests: [
    ['customID' => 'req-1', 'params' => [...]],
    ['custom_id' => 'req-2', 'params' => [...]],
]);
// After processingStatus === 'ended':
foreach ($client->messages->batches->resultsStream($batch->id) as $entry) {
    echo $entry->customID, "\n";
}
```